Food-truck customers text their orders in bursts: "two tacos", then "no onions", then "and a lemonade". The ordering bot's developer inserts a dummy "OK" from the assistant between texts, assuming that roles have to alternate strictly.

The Claude API has no need for those dummy turns. Consecutive messages with the same role are allowed, and the API combines them into a single turn. The ordering rule that does apply concerns the start of the array: the first message must have the role `user`. A valid history in the TypeScript SDK looks like this:

```typescript
const messages: Anthropic.MessageParam[] = [
  { role: "user", content: "two tacos" },
  { role: "user", content: "no onions" },
  { role: "user", content: "and a lemonade" },
];
```

All three texts are treated as one user turn when passed to `client.messages.create`. If the bot sent a menu greeting before the customer's first text, that assistant message cannot be the opening entry.